**Zero data retention and Managed Agents**

*I figured that Claude Managed Agents keeps nothing once a session finishes, especially if I host the sandbox myself. Does it count as zero data retention?*

Generally, no. Claude Managed Agents (beta on the Claude API) is not eligible for zero data retention, abbreviated ZDR. There is one exception: self-hosted Managed Agents under Legacy ZDR. Self-hosting alone doesn't put you in that exception, since it covers self-hosted use under Legacy ZDR specifically. Sessions are also stateful resources rather than one-off requests. A session's transcript remains stored until you delete it, so finishing a session does not by itself remove the transcript.